# Questions about agent features on a self-hosted Claude Managed Agents server

A self-hosted Claude Managed Agents server shares its API with Anthropic's hosted Managed Agents service, but certain features need preparation first.

**Can my agent search the web or fetch pages right away?**
No. Web tools have to be turned on first. The server's inference provider determines which web tools exist, and some fields in the agent definition depend on the provider as well.

**What does an MCP connection require?**
The server keeps an allowlist for MCP servers, and the host of the MCP server you want must be on it. With OAuth credentials, the host of the token endpoint goes on too.

**Can I use the prebuilt skills shown in the hosted Skills guide?**
Those aren't available on a self-hosted server. Upload custom skills, each with its files inside a single top-level folder, such as `my-skill/SKILL.md`.

**Will agents remember things between sessions?**
Agent memory carries across sessions. If you run your own workers, the processes that execute the agent's tools, each needs a writable `/mnt/memory` directory.

**Which example should my event-reading code start from?**
Avoid the first one in the hosted Session event stream guide, because it closes the stream at any pause. A `session.status_idle` event whose `stop_reason.type` is `requires_action` means the session is waiting on a tool call, and the loop should keep reading. With the Python SDK, given a `client` and a `session_id`:

```python
with client.beta.sessions.events.stream(session_id) as stream:
    for event in stream:
        if event.type == "session.status_terminated":
            break
        if event.type == "session.status_idle":
            if event.stop_reason.type != "requires_action":
                break
```

When the pause is for a custom tool call or a confirmation request, only your code can answer it.